**`if sentence_buffer.strip():` after the Claude stream ends**

The check `if sentence_buffer.strip():` guards one last ElevenLabs text-to-speech call in the Claude Cookbook's sentence-by-sentence voice pattern, written in Python. `sentence_buffer` holds streamed text from `claude-haiku-5-5` that has not been synthesized yet. Once the stream is finished, the check tests whether anything other than whitespace remains, and if so that remainder is spoken too, even though it has no closing punctuation.

```python
if sentence_buffer.strip():
    audio_gen = elevenlabs_client.text_to_speech.stream(
        voice_id=VOICE_ID,
        output_format="mp3_44100_128",
        text=sentence_buffer.strip(),
        model_id="eleven_turbo_v2_5",
    )
```